# Checklist: before you give up an old computer that runs Claude Desktop for Claude for Government

A Claude Desktop export zip file moves much of your data between computers that run version 6.6395.0 or later on the same operating system, if your organization allows the move. Some data stays behind, so work through this list while you still have the old computer.

- **Save files from Code sessions that had no folder.** A Code session you started without choosing a folder doesn't move.
- **Copy your Code folders.** The file holds the history of Code sessions in your selected date range, archived ones included, but not their folders. Copy each folder to the new computer and trust it before you import.
- **Export designs and decks.** Artifacts that Claude made are left out, apart from the output files Claude built them from. Export a design or deck first to keep it.
- **Check where project folders sit.** Projects and their instructions are included. A project's files come along only if its folder is directly inside Claude Desktop's `Projects` folder, by default `Claude/Projects` in your home folder. On the new computer you accept the instructions, and to use the files in Chat you add the folder again and start a new chat.
- **Note what else is omitted.** The file excludes sign-ins and their tokens, connectors, and tool permissions such as **Always allow**. It also excludes a project's description, links, and hidden files such as `.env`. For folders you added to a project or task, only the paths travel.
- **Keep the file private.** It has no encryption, so whoever holds it can read everything inside, including passwords or keys written in a chat, a file, or a local MCP server's arguments.